Amateur astronomers upload ever-larger night-sky photos to a stargazing app built on the Claude API. The developer notices that past a certain size, bigger photos stop costing more tokens and wonders whether something is broken.

Nothing is. Each Claude model has a maximum native image resolution made of two limits: the length of the long edge in pixels, and the number of visual tokens (28×28-pixel patches). Crossing either one normally triggers a downscale to the largest size that fits the model's tier, with the aspect ratio kept, and this caps the token cost. Claude 4.7 and later models allow 2,576 px and 4,784 tokens; all other models allow 1,568 px and 1,568 tokens.

Screenshots and zoom images returned to the computer use and browser use toolsets are the exception. The API rejects those with a validation error when they exceed the limits instead of shrinking them.